**Q: We deploy on Google Cloud today and may add AWS. Is the effort parameter usable on both?**

Yes. Effort, the parameter that controls how many tokens Claude spends on a response, is stable on both versions of Claude Models on Google Cloud, the Anthropic managed one and the Google managed one. On the AWS side it is stable on Amazon Bedrock, Amazon Bedrock (bedrock-runtime) and Claude Platform on AWS. The Claude API and Microsoft Foundry carry the same stable status. The feature is also eligible for zero data retention (ZDR), with the caveat that restrictions apply to Covered Models. The model you call must itself support effort.